Since Beatriz pointed Claude Code at her employer's LLM gateway, a proxy in front of the model provider, she can't speak her prompts aloud or pair a running session with her account. She signed in to claude.ai again, and the pairing still fails.

The two features are voice dictation and Remote Control, and both rely on a claude.ai identity. Remote Control needs it to pair a live session with her account, and voice dictation needs it to reach the claude.ai transcription endpoint. Both are unavailable while `ANTHROPIC_API_KEY`, `ANTHROPIC_AUTH_TOKEN`, or an `apiKeyHelper` (a command that fetches the credential) is active.

Remote Control has a second condition: it is disabled while `ANTHROPIC_BASE_URL` points at a non-Anthropic host. That is why a claude.ai sign-in isn't enough on its own. With company sign-in to the gateway, both features stay unavailable.